Skills in Claude Code are folders of instructions, scripts and resources kept in `.claude/skills/`. Each has a `SKILL.md` file with a name, a description and a body. At session start only the name and description load; the full body loads when the skill is invoked, either through a slash command or by auto-matching the task. Anthropic recommends skills for procedural workflows such as deploy or release checklists.